Linux support in Claude Desktop arrived with v1.17377.1, released on 2026-06-30. From that version, Anthropic's desktop app was available for two distributions, Debian and Ubuntu, and for two processor architectures, x64 and arm64. Users installed it as a .deb package. The release notes listed Linux support among the general changes, meaning it was not tied to the Code tab, Cowork or third-party deployments alone.